The multimodal recipe is an entry in the Claude cookbook devoted to vision, the feature that lets Claude work with images sent as input. It provides tips and best-practice techniques for image tasks, with interpreting charts and extracting content from forms as two examples. Its address is https://platform.claude.com/cookbook/multimodal-getting-started-with-vision.